The Contact Signals guide in the Common Room plugin, a partner-built plugin in Anthropic's knowledge-work-plugins repository, lists email and meetings among its activity signals. It interprets an email open or reply as the contact being actively aware of the seller's organization, and it ranks a reply as higher intent. An attended meeting is read as a relationship that has been established, and the guide says to note the meeting type, such as a demo or a QBR (quarterly business review).